**Q: Okay, I've got the Nimble plugin installed in Claude. What do I actually type to make it do something?**

You ask Claude in plain language. The Nimble plugin supports four kinds of request, and its listing gives an example of each. To fetch or scrape a webpage, try "scrape the product listings from this URL". To search the web, ask something like "search for recent funding rounds in AI startups". To discover URLs on a site, use a request such as "map all blog post URLs on example.com". To get a reusable extractor, say "build an agent to extract job listings from LinkedIn".